The Cobrowse JWT (JSON Web Token) in a Zoom Cobrowse integration is to be signed on the backend only, according to the Cobrowse runbook in the Zoom plugin for Claude. The runbook assigns separate handling to the two SDK credentials: the SDK Key is used for the SDK token context, while the SDK Secret is kept server-side.